To compare coding agents on real work, a speech-AI company looked at model quality on its Rust, Python and infrastructure-as-code codebases, at fit with internal tools, at whether an agent could verify its own output, and at zero-friction access for all engineers. The company was Deepgram, and this bake-off of Claude Code against other agents opened its DG2 rebuild. "The model is just better, full stop," was how one Deepgram power user described things once Claude Opus 4.6 arrived.